**Why three `os.environ[...]` and one `os.environ.get(...)` in the Python federation example for AWS? Typo?**

It matches Anthropic's Workload Identity Federation example. The rule, organization and service account IDs use brackets, so Python raises an error if one is unset. `ANTHROPIC_WORKSPACE_ID` uses `.get`, which yields `None` when the variable is missing. All four go into `WorkloadIdentityCredentials`, along with a function that calls STS and returns the token string:

```python
import os

import anthropic
import boto3
from anthropic import WorkloadIdentityCredentials


def get_sts_web_identity_token() -> str:
    sts = boto3.client("sts", region_name="us-east-1")
    resp = sts.get_web_identity_token(
        Audience=["https://api.anthropic.com"],
        SigningAlgorithm="RS256",
        DurationSeconds=300,
    )
    return resp["WebIdentityToken"]


client = anthropic.Anthropic(
    credentials=WorkloadIdentityCredentials(
        identity_token_provider=get_sts_web_identity_token,
        federation_rule_id=os.environ["ANTHROPIC_FEDERATION_RULE_ID"],
        organization_id=os.environ["ANTHROPIC_ORGANIZATION_ID"],
        service_account_id=os.environ["ANTHROPIC_SERVICE_ACCOUNT_ID"],
        workspace_id=os.environ.get("ANTHROPIC_WORKSPACE_ID"),
    ),
)
```

Pass the function itself, without parentheses, to `identity_token_provider`. The Python SDK calls STS again on each refresh.